`ppt-template`, a slash command in the financial-analysis plugin of Anthropic's anthropics/financial-services repository, declares its argument and its tools in the front matter of `ppt-template.md`:

```yaml
argument-hint: "[path to .pptx or .potx file]"
allowed-tools: ["Read", "Write", "Bash", "Glob"]
```

The `argument-hint` line says that the command expects the path to a PowerPoint file with the extension .pptx or .potx. The `allowed-tools` line lists four tools for the command: Read, Write, Bash and Glob. The command's job is to create a reusable PPT template skill from that file.